**One call for the self-hosted worker loop**

Serving managed-agent sessions from a self-hosted environment involves a repeated sequence. The worker polls the queue, prepares the working directory, and downloads the skills of the session's agent. While the tools run, it heartbeats the lease on the work item, and on exit it force-stops before going around again. The Anthropic TypeScript SDK puts all of these steps together in a single method, `client.beta.environments.work.worker(...)`.